A business owner who uses AI well does four things. First comes the choice of what deserves to be handed to AI at all, then an explanation of the vision that the model can act on. The owner also evaluates the response and carries that evaluation into the next step, and finally verifies, attributes and takes ownership of the finished work. Claude Academy's AI Fluency for Small Businesses course names these Delegation, Description, Discernment and Diligence, in that order, and together they make up the 4D Framework.